Kofi, a graduate student, wrote a small helper program that reads a database on his laptop. He wants his Claude Code plugin to use it, but he would prefer not to start and stop it by hand each session.

The fit is a stdio server, one of the Model Context Protocol (MCP) server types in the plugin-dev toolkit's mcp-integration skill. A stdio server runs locally as a child process. Claude Code spawns and manages that process, communicates with it via stdin/stdout, and the process terminates when Claude Code exits, which removes the manual steps that Kofi disliked.

The skill calls stdio best for local tools and custom servers. Its listed use cases are file system access, local database connections, custom MCP servers and NPM-packaged MCP servers. Kofi's helper, built as an MCP server, falls under two of these.